**Where in the Anthropic SDKs and the `ant` CLI are the Workload Identity Federation admin endpoints? I can't find them on the client.**

Look under the organization namespace. Workload Identity Federation (WIF) has three resource groups in the Claude Admin API, and the Python SDK exposes them as `client.organization.service_accounts`, `client.organization.federation.issuers` and `client.organization.federation.rules`.

Casing follows the language. TypeScript spells the first one `client.organization.serviceAccounts`. Go and C# capitalize the names: `client.Organization.ServiceAccounts`, `client.Organization.Federation.Issuers` and `client.Organization.Federation.Rules`.

The `ant` CLI separates the parts with colons: `ant organization:service-accounts`, `ant organization:federation:issuers` and `ant organization:federation:rules`. Whichever client you pick, the calls need an OAuth access token with the `org:admin` scope, because these endpoints don't take Admin API keys.